# Troubleshooting Claude centralized management

These entries cover centralized management, the beta on Claude Enterprise plans that gives a parent organization (the company) a console at admin.claude.com above its child organizations (its individual Claude organizations).

**Parent owners and admins can't manage the console from the office network.**
On a network with tenant restrictions, the parent organization ID has to be among the allowed IDs in the `anthropic-allowed-org-ids` header. It should be added before anyone starts setup, and the IDs already in the list stay.

**Setup fails on a restricted network.**
Check the same list for the child organizations administered by the person running setup. Setup may fail when they are missing.

**Organizations that approved enrollment are being asked again.**
Someone changed the proposed parent admins. Any such change sends the approval request back to every child organization.

**One organization hasn't approved.**
You can send a reminder. Once seven days pass without approval, an eligible admin of a different organization may be able to approve on its behalf.

**A parent owner can't sign in to a child organization.**
This is expected. Holding a parent owner or admin role grants no membership in a child organization and no sign-in to it. Add the person to that organization as you would any user. For auditing configuration or viewing compliance data across child organizations, parent owners and admins can use the API.

**A child admin can see groups meant for another organization.**
The Groups page contains groups synced from the identity provider and groups created by hand. Group availability, the control that will decide which child organizations can see and use a group, hasn't been released. Until it is, every group under the parent is visible to every Enterprise child organization admin.